`claude plugin test`, which runs a Claude Code mod's automated tests, prints each test's name with whether it passed, then the pass and fail counts, then a summary of how many tests ran across how many files. The bracketed timings differ between runs. For one passing test in `first-mod`, the output looks like this:

```text
tests/first-mod.test.ts:
(pass) /tally reports the tool calls the mod has seen [22.87ms]

 1 pass
 0 fail
Ran 1 test across 1 file. [0.19s]
```